A triage agent, as Anthropic's Zero Trust for AI agents guide describes it, is a model placed at the front of a security team's alert queue. It has read-only access to the team's SIEM (security information and event management system) and a well-scoped set of query tools. With these, it can direct analyst attention to the alerts that most need human judgement. The guide recommends that every inbound alert receive this kind of automated first-pass investigation before a human sees it.